`enabled = false`, set in the `settings` of an `anthropic_beta_claude_tag_slack_channel` Terraform resource, turns Claude off in that Slack channel. Use it, and keep the resource, when turning Claude off is the only goal. Removing the channel from Claude Tag is different: a removed channel inherits whether Claude is on, so Claude can come back.

```hcl
resource "anthropic_beta_claude_tag_slack_channel" "incidents" {
  slack = {
    workspace_id = "T01ABCD2EFG"
    channel_id   = "C0123456789"
  }

  settings = {
    enabled = false
  }
}
```

Keep any other settings you need in `settings`, because Terraform clears omitted ones, except reply mode. The Claude Tag API is in beta, for Claude Enterprise organizations only.